A wrong severity or owner on an escalation is fixed with a reply in its thread. Writing that ticket ESC-4472 should be a P2, since the customer is unable to onboard a new team, gets Claude Tag to change the rating. To have the correction kept for the channel and not just applied to that one ticket, ask Claude to remember it. The Claude Tag feature that holds such corrections is called channel memory.